A widening gap between the developer hours on hand and what projects required was putting at risk the ability to deliver for clients while keeping code quality up. This was the problem facing Classmethod, a cloud integrator in Japan, before it adopted Claude Code. In Anthropic's customer story, the company said its engineers "were unable to dedicate sufficient time to the tasks they should be focusing on."